**Which Secret name and key does the MCP tunnel Helm chart expect for the setup token?**

For a Claude Enterprise MCP tunnel on the "Setup token" certificate option, the Secret is `tunnel-setup` and the key is `setup-token`. In `values.yaml`, `certificates.setupTokenSecret: tunnel-setup` points the chart at it. Run this in bash or zsh. It deletes any earlier copy, then reads the token at a silent prompt:

```bash
kubectl -n mcp-tunnel delete secret tunnel-setup --ignore-not-found
(
  printf 'Setup token: '; read -rs TOKEN; echo
  [ -n "$TOKEN" ] && printf %s "$TOKEN" |
    kubectl -n mcp-tunnel create secret generic tunnel-setup \
      --from-file=setup-token=/dev/stdin
)
```

Success looks like `secret/tunnel-setup created`. If you gave the install a name other than `mcp-tunnel`, put that name in as the namespace. The setup component uses the token with the tunnel certificate API, which is in beta.